**A dashboard of transmitted tokens shows the wrong number**

Imagine a monitor that adds up the input of each request to estimate how much allowance an agent has used. For Anthropic's three-request audit illustration it would report roughly 20,820 tokens, while the amount actually deducted was 19,000. Prompt-cached input on the second and third requests was larger again. The sum includes resent history, which is counted only once against `task_budget`. That advisory allowance is a Claude API beta (`task-budgets-2026-03-13`), and its countdown is visible only to the model.